**Q: My custom command in Claude Code contains `ID$1`, and the argument isn't filled in anymore. It comes through literally.**

That's expected from version 2.1.347 on. The December 14, 2026 release of Claude Code changed skills and commands so that a `$N` placeholder (a dollar sign followed by a number) written after one or two capital letters stays exactly as written. `ID$1` fits that pattern, so it's left alone. Use `$ARGUMENTS[1]` instead:

```
Stays as written:  ID$1
Use instead:       ID$ARGUMENTS[1]
```

The change covers skills as well as commands, so search both for places where one or two capitals come right before a `$N`.